Performance, listings, stock, prices and campaigns are the five areas of back-office work that the reference merchant agent in anthropics/commerce-agents handles with an operator. Each area is a flow, and each flow is a skill under `merchant-agent/skills/`: performance-insights, catalog-listings, inventory-operations, pricing-promotions and marketing-campaigns. The agent does not have a separate backend for each flow. All five run over one backend, the `MerchantBackend` found in `merchant_agent/backend.py`.